# How to Consume MCP Tasks in an MCP Client

MCP Tasks lets a Model Context Protocol server answer a slow request with a task handle that the client polls. These steps cover the path from opting in to reading the outcome.

**1. Declare the extension.** Put the identifier `io.modelcontextprotocol/tasks` in the client's per-request capabilities. The server advertises the same extension in its own `server/discover` capabilities.

```jsonc
{
  "jsonrpc": "2.0",
  "id": 1,
  "method": "...",
  "params": {
    // Other fields...
    "_meta": {
      // Other fields...
      "io.modelcontextprotocol/clientCapabilities": {
        "extensions": {
          "io.modelcontextprotocol/tasks": {},
        },
      },
    },
  },
}
```

**2. Accept both result shapes.** The server chooses, request by request, whether to create a task. The extension capability is the client's only opt-in, and there is no per-tool warmup or per-request flag. A supported request such as `tools/call` can therefore come back as either the final result or a task handle.

**3. Recognize a task.** A handle arrives as a `CreateTaskResult`, marked by `resultType: "task"`. It contains a `taskId`, an initial status, a TTL and a suggested polling interval. The server durably creates the task before it sends this response.

**4. Poll.** Call `tasks/get` with the `taskId`, respecting the `pollIntervalMs` value, and repeat until the status is terminal (`completed`, `failed` or `cancelled`). Every response reports the current status. If that status is `input_required`, answer the entries in `inputRequests` through `tasks/update` and keep polling.

**5. Read the outcome.** For a `completed` task, the `result` field holds what the original request would have returned synchronously. For a `failed` task, the `error` field holds the JSON-RPC error.